Claude Sonnet 4.5's circuit board reference designs were preferred by Diode Computers' electrical engineers in blind head-to-head evaluations against two other models, according to a caption in Anthropic's December 12, 2025 article "Making Claude a better electrical engineer." Against Opus 4, the split was 60% vs 40%. Against Sonnet 4, the split was 82% vs 18%.